Quarterly estimates and 1099 lists that Claude produces through Anthropic's small-business plugin are meant to be handed to a CPA, a certified public accountant, as prep material. They are not advice, a header on every output states this, and nothing is ever filed on the owner's behalf. Both restrictions, the ban on giving tax advice and the ban on filing, are written into the plugin's `tax-prep` skill.